An agentic loop migrated from Claude Haiku 4.5 to Claude Haiku 5.5 no longer has context awareness tags injected, since the newer model changed that behavior. A developer who wants Claude Haiku 5.5 to work against an explicit budget during the loop can supply one directly. The Claude Platform feature for doing so is task budgets, which is in beta.